**What does the Activity Feed record for Claude Tag Bundle credentials? I figured `rotated` fires every time a secret changes.**

The rotated event is narrower than that. `ccr_agent_proxy_credential_rotated` is recorded when a credential's secret is replaced outside the Claude Tag API. Replacing a secret is one of the exceptions where API changes and claude.ai changes don't record the same events.

The other three credential events are:

* `ccr_agent_proxy_credential_created`: a credential was added.
* `ccr_agent_proxy_credential_updated`: the credential's name, hosts, or `auth` changed.
* `ccr_agent_proxy_credential_deleted`: a credential was deleted.

The Claude Tag API is in beta and available to Claude Enterprise organizations only.